Graduate student Mei wants a Claude Code add-on that keeps an archive of her very long research sessions. She planned to load the whole conversation, process it as one string, and save everything in the add-on's own storage.

Her add-on is a mod, a plugin with event hooks, and three mods API limits shape the design:

- `$.session.messages()` returns the newest 4,096 entries, so a longer session's oldest entries are not included.
- `$.store` holds 4 MiB of JSON in total.
- `$.session.redact` accepts text up to 100,000 characters, and a call with longer text rejects.

Mei should save compact summaries in `$.store` to stay within 4 MiB, and collect entries before they fall outside the newest 4,096. Any text she passes to `$.session.redact` needs to be 100,000 characters or shorter per call.